Marguerite manages the engineers behind a Tier 1 SDK for the Model Context Protocol (MCP). Two of them are out sick, the preview build will be late, and she fears either delaying the specification for everyone or being demoted on the spot.

MCP's release cycle spells out what a missed SDK milestone triggers. If an SDK misses its beta date (1.5 months before release for Tier 1) or its stable date (before the specification is published), release managers escalate the miss to the Core Maintainers and the SDK Working Group. They also report it in the release guidance.

The specification release is not postponed by an SDK delay, and the delay does not automatically change the SDK's tier. Marguerite should expect the escalation and work with the release managers to record the gaps, owners, and expected resolution dates in the public readiness summary.